# Code review: an "organization's mods only" policy for Claude Code

**Goal of the change:** run our policy mod, `acme-guard`, and refuse mods that users bring. A mod is a plugin that runs code inside Claude Code. The refusal comes from the built-in guard, Claude Code's own policy mod.

The submitted keys, placed in a project settings file:

```json
{
  "prependPlugins": ["acme-guard@acme-tools"],
  "pluginConfigs": {
    "sec-default@builtin": {
      "options": { "allowManagedModsOnly": true }
    }
  }
}
```

**Wrong file.** Guard options count only in managed settings. In user, project or local settings, or in a `--settings` file, an entry for `allowManagedModsOnly` or `allowModsToOverrideDenyRules` neither sets nor loosens anything.

**Wrong key.** `pluginConfigs` is read only under `cc-plugin-sec-default@builtin`. The short form `sec-default@builtin` works in `prependPlugins` and not here.

**Guard missing from the list.** When managed settings set `prependPlugins`, the list has to name the guard to keep it. No guard option applies where the guard doesn't load.

**Missing keys.** The mod needs its marketplace declared and its plugin enabled, and the policy includes `disableSideloadFlags`.

Requested `managed-settings.json`:

```json
{
  "extraKnownMarketplaces": {
    "acme-tools": {
      "source": { "source": "directory", "path": "/opt/acme/claude-plugins" }
    }
  },
  "enabledPlugins": { "acme-guard@acme-tools": true },
  "prependPlugins": ["acme-guard@acme-tools", "sec-default@builtin"],
  "pluginConfigs": {
    "cc-plugin-sec-default@builtin": {
      "options": { "allowManagedModsOnly": true }
    }
  },
  "disableSideloadFlags": true
}
```

Under this version, `acme-guard` runs first and the guard second. Claude Code refuses users' mods, so their hooks never run, while settings hooks, status lines and `/goal` continue to work for users.